Getting a plant from "we found a bad part" to "we fixed the reason, and we can prove it" is the job of Chain 2 in the Claude for Manufacturing plugin. That chain starts with `ncr-writeup`, continues into `root-cause-capa`, and finishes on an 8D (the eight-discipline report) together with a redacted pack for the customer. The skill that runs this whole quality sequence is called `inspection-to-capa`, and it lives in the anthropics/claude-plugins-official repository on GitHub.